Agent IDs and a workspace ID are extra values you might need when registering an issuer, the URL identifying your organization, for workload authorization grants in Claude Managed Agents (a by-request Claude API beta). For agent IDs, include every agent that calls the MCP server in a multiagent session; an inline agent uses the identity of the session's agent. For a workspace ID, use the workspace where the sessions run. It covers every current and future agent in that workspace.